**What it could do versus what it did**

An incident responder at a media company is reviewing a tool process that behaved oddly on an editor's workstation last week. All he has is its permissions: it could read the project folder and reach the internet. His report keeps saying "may have".

The process is a local Model Context Protocol (MCP) server, a program that an MCP client launches to offer tools. What he lacks is an audit trail. Where their tooling supports it, administrators should log MCP activity on managed machines, recording which server was involved, which tool was used, and when.

With such logs, an incident review can reconstruct what a compromised or overreaching server actually did instead of guessing from its permissions. The condition matters: logging depends on what the organization's tooling supports. Audit logs of MCP activity are one of the five items on the MCP fleet security checklist.